**Anthropic's crop tool recipe and the zoom technique**

The crop tool recipe is an entry in Anthropic's cookbook, published at https://platform.claude.com/cookbook/multimodal-crop-tool. It covers a technique for vision work with Claude: supplying a tool that lets the model "zoom" in on whichever region of an image matters for the question at hand. An agent skill is the other way to provide the same ability. Anthropic describes this as a further boost on top of the improved vision in Claude Opus 4.5 and Claude Opus 4.6, and its testing found consistent uplift on image evaluations when zooming was possible.